**Where do I start if I want my SPIRE workloads to call the Claude API without an API key?**

Use Workload Identity Federation, which exchanges the workload's JWT-SVID (the signed JWT carrying its SPIFFE identity) for an Anthropic access token. In the Claude Console, open the Workload identity page at `platform.claude.com/keys/workload-identity`, click **Connect workload**, and choose **Custom OIDC**.

The wizard takes you through three steps: registering the federation issuer, creating a service account, and creating a federation rule. It creates those resources for you. If you would rather script the setup, the same issuer and rule values can be sent to the Admin API instead of being entered in the wizard.